**I've put a lot of work into the standalone Claude Science desktop app. Now that it's moving into Claude, do I have to start over from scratch?**

No. People who used the standalone Claude Science app can bring their work over to Claude Science in Claude, and the Claude Science migration FAQs explain how to do it.

Access to Claude Science, the beta set of scientific research tools, is moving from the desktop app to claude.ai/science. It is rolling out on Pro, Max, Ultra, Team, and Enterprise plans. On a Team or Enterprise plan, check that an Owner or Primary Owner has turned it on in Organization settings > Claude Science, because it needs to be enabled there first.